Port 587, a direct connection and STARTTLS describe how a self-hosted Claude Managed Agents server delivers its alert email. A different port can be configured, but the connection still uses STARTTLS. The certificate presented has to be one that the Claude Managed Agents server trusts, and your own certificate authority can be added for that purpose. Check these points when choosing the SMTP server that you will name in `mail.host`.